Priya runs the back office of a small bike shop and writes Ruby in the evenings. She wants a terminal chatbot that can use the tools of a server her colleague already built, and she wonders whether her Linux laptop with Ruby 3.1 is enough.

The Ruby version of the Model Context Protocol (MCP) tutorial "Build an MCP client" fits her goal: it builds an LLM-powered chatbot client that connects to MCP servers, the programs that expose tools to such a client. It has three requirements:

* a macOS, Windows or Linux computer
* Ruby 3.2.0 or higher, which the Anthropic Ruby SDK requires
* an Anthropic API key for Claude

Her Linux laptop qualifies, but Ruby 3.1 is below the minimum. She needs to upgrade to Ruby 3.2.0 or later and obtain an Anthropic API key before starting.